An e-learning platform loses one university client and gains another in the same week. To save effort, a developer proposes repurposing the departing client's already approved record for the newcomer. His nightly sync also rewrites these records whenever account details shift.

Both habits conflict with how Enterprise Frontier Safeguards (EFS) works on Claude Platform. The record is a user profile, and the eligibility mark on it covers only the customer it was made for. Reusing it for a different customer isn't allowed, so the new university needs its own profile, eligibility check and mark.

The sync needs reining in as well. A customer's user profile shouldn't change. When a change is necessary, the limit is one in any 30-day period, which a nightly job could easily exceed.